Nadia, a platform engineer at a streaming startup, has encryption keys in place for three regions of Claude on Google Cloud's Agent Platform. She needs a new key for US traffic, no key for the EU any longer, and `sg` left alone.

The `cmek` parameter of the Claude API beta endpoint Update Google-Managed Project Data Controls handles all three in one `POST /v1/organizations/providers/google/projects/{project_number}/data_controls`. Sending `cmek`, the customer-managed encryption key control, with `type: "enabled"` turns it on or changes its keys while it is on. The optional `external_key_ids` map is keyed by region code, such as `us` or `eu`. An External Key ID (`ekey_...`) sets that region's key, `null` removes it, and a region left out keeps its key.

```json
{
  "cmek": {
    "type": "enabled",
    "external_key_ids": {
      "us": "ekey_01SDCCSbTxrXDpWc1phhtcfK",
      "eu": null
    }
  }
}
```

While the control is on, at least one region must have a key, so Nadia can't set every region to `null`.